`Picked up session <session-id>` is logged by a Claude Code self-hosted runner when it takes a queued session, together with the runner's active count and capacity. In a self-hosted environment (public beta, Team and Enterprise plans), a queued session goes to the next available runner, so this line in a runner's output shows which host took it. The session's work and Claude's replies are read in the browser at claude.ai/code.